A trip planner runs on Claude Fable 5.1, sends one quick turn to Claude Opus 5, then switches back. Its developer keeps a separate history per model, assuming that the detour ruins the earlier reasoning.

One shared history is enough, provided the client keeps it intact. On the Claude API, reasoning travels in `thinking` blocks. After the return, Claude Fable 5.1 reads all of them: its own from before the switch, the older model's block, and those it creates afterward. This was observed through four turns. A turn from another model in between does not break the chain of Claude Fable 5.1 blocks.

If the planner later sends that same history to the older model again, exactly the Claude Fable 5.1 blocks are dropped for that call, and the older model keeps its own.